Before starting a deep debugging session on a Zoom UI Toolkit integration, a developer can run a short preflight pass that quickly catches the most frequent failures. The partner-built Zoom plugin for Claude, kept in the anthropics/knowledge-work-plugins repository, supplies a checklist for that first pass. The file is `skills/ui-toolkit/RUNBOOK.md`, and its title is "UI Toolkit 5-Minute Preflight Runbook".